**Q: We cap token use per person in Claude Desktop. Do people get any heads-up before they run out, and can I pick when?**

They do in third-party (3P) deployments. Claude Desktop v4.29.0 (2026-10-27) added a warning in Cowork, Chat and Code that appears once a person has used 75% of the token limit. That limit is the one you set with `inferenceMaxTokensPerWindow` and `inferenceTokenWindowHours`.

To move the threshold, set `inferenceTokenWarningPercent` to a value from 1 to 100. A value of `50`, for instance, shows the warning at half of the limit. When the person reaches the limit itself, the warning reads "Token limit reached" and cannot be closed.